URL encoding is required for every parameter value in a `https://claude.ai/code/new` link, the address that opens a prefilled Claude Code session page in the Claude app for iOS and Android. The rule covers `q` (or `prompt`), `repo`, `branch`, `mode`, and `model`. Spaces have a specific form: each one is written as `%20`, and `+` is not the form to use. A prompt of several words therefore looks like this:

```text
https://claude.ai/code/new?q=Find%20why%20the%20deploy%20failed
```